**Release gate: sign-off criteria before a cloud deployment sends user profile IDs**

These gates apply to a service that calls Claude through Amazon Bedrock, Vertex AI or Microsoft Foundry and wants each request attributed to an end customer. The mechanism is a user profile, a customer record whose `uprof_` ID accompanies the request. Clear the gates in order, since sending the ID is the last step.

**Gate 1: the profiles exist.** They were created in a Claude API organization. For Bedrock and Vertex AI, an organization on Claude Platform on AWS passes too.

**Gate 2: the link is done.** The thing linked to that organization varies by cloud.

| Platform | What to link |
| --- | --- |
| Amazon Bedrock | The AWS account |
| Vertex AI | The Google Cloud project |
| Microsoft Foundry | The organization that holds the Foundry resource |

**Gate 3: the target is eligible.** A Foundry deployment qualifies only if it is hosted on Anthropic. A Bedrock model and endpoint qualify only if they take the ID; otherwise the request can return a 400.

**Gate 4: sending is switched on.** With the earlier gates cleared, every request for a customer carries that customer's ID. Requests without a profile are attributed to no customer.

**Evidence that doesn't count.** On Bedrock and Vertex AI, reviewers reject "the test call succeeded" as proof that an ID is correct. Those two platforms give no such confirmation through a successful response, so a wrong ID can slip by. Compare the value being sent with the ID that was stored when the profile was created.